A design studio's owner has added a filter to a video program and wants her studio credited and its logo left out of others' products. The program is under the GNU General Public License v3.0, which THIRD_PARTY_NOTICES.md in the anthropics/skills repository reproduces for FFmpeg 7.0.2.

Section 7 lists six kinds of terms that may supplement the License for added material, if that material's copyright holders authorize it: (a) warranty disclaimers or liability limits differing from sections 15 and 16; (b) preserving specified reasonable legal notices or author attributions; (c) prohibiting misrepresentation of origin, or requiring modified versions to be marked; (d) limiting publicity use of licensors' or authors' names; (e) declining to grant trademark rights; (f) requiring indemnification of licensors and authors by anyone who conveys the material with contractual assumptions of liability. Attribution falls under (b) and trademarks under (e).